**Letting a confined runner reach Anthropic directly**

Sofia manages build infrastructure for a robotics firm, and some of her Claude Code self-hosted runners need to contact Anthropic's API without going through her proxy. The nftables runner egress rule on their Linux VMs sends API calls through the self-hosted Agent Proxy (public beta), but it allows TCP 443 to addresses in a set named `direct_api`.

To reopen direct access, she adds a hosts entry for `api.anthropic.com` and adds the Anthropic API's IPv4 inbound range on the VM:

```bash
sudo nft add element inet claude_runner direct_api '{ <api-range> }'
```

A reload or reboot closes that access again. For runners that register directly, she writes the range into the set in `/etc/claude-runner-egress.nft`:

```text
set direct_api {
  type ipv4_addr
  flags interval
  elements = { <api-range> }
}
```